**OpenTelemetry export**

OpenTelemetry export in Claude Desktop on 3P (a third-party provider deployment) sends data to the organization's own collector and covers many capabilities of the Compliance API and Analytics API. By default it carries metadata only. That metadata includes the user's identity and the paths of connected folders. When skill scanning is turned on, a scan summary can quote the skill. Admins may opt in to prompt and tool content, and that content goes only to their collector.